**Matching iframe height to content, and offering a file download**

For an MCP app widget's iframe to follow the height of whatever the widget renders in the chat, the script builds its `App` instance with an extra option:

```js
new App(info, caps, {autoResize: true})
```

Handing the user a file is a separate job that goes through the host. The widget supplies a name, a MIME type and base64 content, and the host mediates the download. The `build-mcp-app` skill of the `mcp-server-dev` plugin lists the ext-apps method for it as:

```js
app.downloadFile({name, mimeType, content})
```